A stores supervisor notices that a hydraulic press broke down only twice last year, yet it tops the list for lost production time. Each failure kept the press idle for a long stretch. He wonders what the pattern says about what his stockroom should hold.

The bad actor mode of the breakdown-diagnosis skill in the Claude for Manufacturing plugin ranks assets both by total downtime minutes and by failure frequency, and it reads this combination plainly. High minutes with low frequency means one or two catastrophic failures. According to the skill, that points at a major component, a rebuild, or a spare that should be on the shelf. For the supervisor, the last option is the one within his reach: check whether the part behind those long outages was something the plant should have had in stock.